**We own our Slack workspaces through an Enterprise Grid. Set Up Slack Channel in the Claude Tag API returns 404 for a channel I can see in Slack. What's it checking?**

Your own view of the channel isn't the test. Before doing anything else, a Set Up Slack Channel request confirms these conditions, and a failure returns `404`:

- The channel belongs to the workspace.
- The channel hasn't been archived.
- Claude's Slack app can see the channel.
- The app is installed in the workspace.

The last condition changes for you: when an organization owns the workspace through an Enterprise Grid, the app must be installed on the Grid. Verify each condition in Slack. The Claude Tag API is a beta limited to Claude Enterprise organizations.